Priya's platform team already runs agent sandboxes for a staging setup on Kubernetes. The analytics group now wants its own setup, and she assumes that means building another cluster.

One cluster is enough. Self-hosted sandboxes for Claude Managed Agents install with the Helm chart `cma-sandboxes`, and each release holds one environment in a namespace of its own. For a second environment, Priya creates a second namespace labelled the same way as the first. She gives it its own Secret and its own certificate, whose name is that namespace's Service address, then runs a second install with the same settings file:

```sh
helm install cma-second oci://us-docker.pkg.dev/anthropic-public-registry/sandboxes/charts/cma-sandboxes --version <version> --namespace cma-second -f cma-values.yaml --wait
```

On EKS, the shared file leaves `runtimeClass.create` out, and this later release adds `--set runtimeClass.create=false` to its install and to every upgrade.